**Question:** I forgot to pass `budget` when I created a long-running Claude Managed Agents session. I'll patch one in now with an update, right?

**Answer:** No, that request returns a 400 error. A session budget (beta) can only be attached at creation. Three kinds of budget update fail with a 400:

1. Adding a budget to a session created without one, which is your case.
2. Re-adding a budget after it was removed.
3. Setting the budget at or below the session's consumed list cost, meaning its spend priced at public list rates.

For the third, the message is `budget.max_list_cost must be greater than the session's consumed list cost`. Read `usage.list_cost` and choose a value a cent or more above it, because the reported figure is rounded.